Reef-aquarium hobbyists use an app that works out supplement doses from water test results. The calculation lives in a long Python file, which the developer pastes into every prompt so that Claude can follow the logic. The code fills context on each request, yet users want only the final numbers.

Packaging the file in an Agent Skill avoids that cost. A Skill is a directory of `SKILL.md` instructions and supporting files, and it runs in a code execution environment with filesystem access, bash commands and code execution. Claude can therefore run a utility script through bash without loading its full contents into context. Only the script's output consumes tokens.

The instructions should state plainly that the script is to be executed:

```markdown
Run `scripts/calculate_dose.py` to compute the doses
```

The short result enters the conversation, and the program's code stays on the filesystem.